/performance-review is a skill that ships in the Human Resources plugin for Claude Cowork. It structures a performance review and provides templates for three parts of the cycle: a self-assessment, a manager review and calibration prep. The skill is meant as a starting point. Where an admin manages plugins, the Human Resources plugin may not be available to a given user yet.